**Q: There's a shell script named `init-firewall.sh` in the Claude Code reference dev container. What does it do, and can I drop it?**

`init-firewall.sh` limits the container's outbound network traffic to the destinations the script allows. Because a firewall inside a container needs extra permissions, the reference configuration in the `anthropics/claude-code` repository also adds the `NET_ADMIN` and `NET_RAW` capabilities through `runArgs` in `devcontainer.json`.

You can drop it. Claude Code itself requires neither the script nor those capabilities, and your own network controls can do the job instead. Keep some form of outbound restriction if you run Claude Code with `--dangerously-skip-permissions`, because a session without permission prompts can reach anything the container's network policy allows.